**Q: To roll up gas costs in TRES Finance, I was going to set `fees: ONLY` and add `subtxType: GAS` to be precise. That's the tighter setup, isn't it?**

No, it loses data from the rollup. According to the tres-rollup-rules skill in the TRES Finance plugin for Claude Code, `fees: ONLY` already selects both GAS and FEE sub-transactions. Adding `subtxType: GAS` is redundant and wrongly drops the FEE sub-transactions, so a gas/fee rollup uses `fees: ONLY` by itself.

The `fees` field of a rollup rule, which consolidates repetitive sub-transactions into one entry per interval, takes three values. `INCLUDE` covers transactions plus their fees, `EXCLUDE` covers transactions without fees, and `ONLY` covers just the fee sub-transactions.